# Recipe: narrow Claude's MCP tools when a task enters its review phase

**Goal.** A release assistant on the Claude Messages API, running `claude-fable-5-1`, uses tools from two MCP connector servers, `deploy` and `tracker`. Once review begins, it should lose the entire `deploy` toolset and the single `close_ticket` tool, without losing the prompt cache.

**1. Leave `tools` alone.** Mid-conversation tool changes (beta) depend on declaring the full tool set once and never editing that array. Availability is then adjusted between turns with `tool_removal` and `tool_addition` blocks.

**2. Send a beta header.** Use `inline-tools-2026-09-15` on the Claude API, Claude Platform on AWS, Claude Models on Google Cloud (Anthropic managed) and Microsoft Foundry. Those four also accept `mid-conversation-tool-changes-2026-07-01`, but the first header is the one to send where both work. Amazon Bedrock and Claude Models on Google Cloud (Google managed) take only `mid-conversation-tool-changes-2026-07-01`.

**3. Append one system message.**

```json
{
  "role": "system",
  "content": [
    {
      "type": "tool_removal",
      "tool": {"type": "mcp_toolset_reference", "server_name": "deploy"}
    },
    {
      "type": "tool_removal",
      "tool": {"type": "mcp_tool_reference", "server_name": "tracker", "name": "close_ticket"}
    },
    {"type": "text", "text": "Review has started. Report findings only."}
  ]
}
```

The toolset reference needs just the server's name, while the single-tool reference adds the tool's `name`. The `text` block delivers a new instruction alongside the removals, and the change holds from this point in the conversation onward.

**4. Check the position.** The usual placement rules for mid-conversation system messages apply here too, and a message with tool changes can't directly follow a paused turn.

To restore either target later, send the same reference in a `tool_addition` block.